Agents at a bicycle shop's support desk complain to their team lead that notes typed for one customer are replaced when they switch to another customer's conversation. The lead passes the report to the developer who maintains their Zoom Contact Center web app.

The Contact Center web troubleshooting guide in the partner-built Zoom plugin, part of Anthropic's knowledge-work-plugins repository, describes this as engagement data getting overwritten. The cause it gives is that state is keyed globally instead of by `engagementId`, the identifier of an individual engagement. With one shared key, data saved for a second engagement lands in the same slot as the first.

The guide's fix is to persist and restore state per engagement key. The developer saves each set of notes under its `engagementId` and loads the matching set when an agent returns to that engagement.